A plain string such as `claude-sonnet-5-6` or `claude-opus-5-6`, with nothing prepended and without an `@` separating a date, is how the Claude API names a model. The same unmodified strings are correct when Anthropic's service is called through a Google Cloud project. On that platform, Claude Models on Google Cloud (Anthropic managed), existing Claude API model IDs need no rewriting.